Running eval tasks by hand and pasting answers into a spreadsheet fails at scale, and the runs can't be compared because each was done slightly differently. Anthropic's alternative is a single command that loads every test case, launches a trial on the agent runtime, grades the finished run and sends the results to the observability platform. Real systems stay unchanged, since the agent's changes go to a log that the graders inspect. The component that does this is the evaluation harness, covered in "Don't let infrastructure slow down your agent build" (December 14, 2026).